**Access level changes for individuals after a folder move**

Some people have an individual share on a containing folder (direct or indirect) on both sides of an artifact folder move, but at different access levels. The Claude Compliance API takes the highest level that any containing folder gave each person before and after, leaving the moved folder's own sharing out of the comparison. On the `claude_artifact_folder_moved` activity from `GET /v1/compliance/activities`, the number whose level went up is `member_raised_count` and the number whose level went down is `member_lowered_count`. A count that could not be determined is omitted.